**Dict-like proxies passed across turns of a thread in Python**

A Python application may supply `system` or `tools` through a lazy or wrapping proxy that claims to be a `dict` but is not one. An equal proxy passed on a later turn used to be refused instead of continuing the conversation. Comparing these objects as mappings fixed that, and the change shipped with a performance improvement to message threads in version 2.21.0 (2026-12-14) of the Anthropic Python SDK, which made the per-turn check of `system` and `tools` faster.